**I dedupe fallback entries by string comparison. Is that enough?**

*My code puts the `model` values in a set before calling the Claude API.*

It may miss cases, because the check in server-side fallback (beta, `server-side-fallback-2026-07-01`) compares the model that each entry resolves to. When two entries in `fallbacks` resolve to the same model, the request fails with a 400 `invalid_request_error`:

```text
`fallbacks[{index}].model` '{entry}' duplicates an earlier entry in the fallback chain.
```

The message gives the position and the `model` value of the later entry, which makes the pair easy to find. Remove either one of the two entries and send the request again.